**Q: New admin here. Which setting lets our people share Claude plugins with individual coworkers?**

It is the skill sharing setting, the one that controls whether people in your organization can share skills. Anthropic's Claude changelog says that sharing a plugin with people follows that setting, so turning skill sharing on also turns on plugin sharing with people. Keep that link in mind before you enable it: the change covers both skills and plugins. This applies on Team and Enterprise plans in Claude apps, for plugins that the person sharing uploaded or created. On Enterprise, sharing a plugin with groups becomes available once an admin turns group sharing on.